Oluwaseun operates one shared server for a warehouse team, and several workers use it at once from different applications. His code keeps pending questions in a single list and accepts whichever answer arrives next, so one worker's reply could settle another worker's question.

The server speaks the Model Context Protocol (MCP), and those questions are elicitation requests, which a server uses to ask a user for information through the client. MCP version 2026-07-28 requires that servers MUST bind elicitation requests to the client and user identity. Each request therefore has to be tied to the particular client and person that it was issued for.

To establish who that person is, the server MUST NOT rely on client-provided user identification without verifying it, because that can be forged. Where state is stored on a remote server, user identification MUST come from MCP authorization credentials when possible, such as the `sub` claim.